# Worked example: an interrupted wait with Claude API async tools

An application on a model that supports async tools has the wait tool (`wait_20261101`) in `tools`. Claude calls a custom test tool twice, as `toolu_01` and `toolu_03`.

**Step 1.** The application answers both calls with running results, which are first results with `"status": "running"`. One says "Started job 12. The tests are still running." and the other names job 13. Each is short and holds no output, since content resembling a final outcome can lead Claude to consider the call done. Neither includes text from sources outside the application's control.

**Step 2.** Claude calls only `wait`, as `toolu_04`, and the application holds the call by leaving it unanswered.

**Step 3.** The user asks a question just as job 12 finishes. The application stops holding and sends one message:

```json
{
  "role": "user",
  "content": [
    {
      "type": "tool_result",
      "tool_use_id": "toolu_04",
      "content": "A result arrived. If a message from the user follows that you have not answered and it needs a tool call, make that call now. Otherwise write your reply in a response with no call, even if you can only say that the work is still running. Do not call wait in that response."
    },
    {
      "type": "tool_result",
      "tool_use_id": "toolu_01",
      "content": "Job 12: 227 passed, 1 failed: test_login"
    },
    { "type": "text", "text": "How far along are the tests?" }
  ]
}
```

The answer to `toolu_04` is an ordinary result, because a wait call can't be answered with a running result. Job 13 stays running, so the answer ends with a space and the instruction that Anthropic recommends. The late result, the output sent afterward for `toolu_01`, shares the message and repeats the job ID, which can help Claude tell the two calls apart. The user's words come last.